A packaging designer is waiting on a label redesign tracked in Wrike. Has it been signed off? What did reviewers say about it, and which colleague should he chase? He would also like to leave a reply on the item while he is working in Claude.

Three pairs of tools in the Wrike plugin for Claude match those questions. For discussion, `get_item_comments` gets the comments on an item and `create_item_comment` adds one. For people, the plugin has `get_users` and `search_users`. For sign-off, it has the approval tools `get_approvals` and `search_approvals`. Among these six, the only name that begins with "create" belongs to the comment tool; the user and approval tools are named as get and search operations. They are part of the 24 tools in the plugin's listing at claude.com/marketplace/plugins/wrike.